Recent chat messages, active channels, sent email, recently touched documents, and recent and upcoming calendar events make up the activity that Claude collects for a deep scan of a user's work. The data is gathered from the MCP sources that are available. A user of Anthropic's productivity plugin (anthropics/knowledge-work-plugins) triggers this scan by running the `update` skill in its comprehensive mode:

```bash
/productivity:update --comprehensive
```